Following a runbook from the top, an engineer at a courier cooperative is about to generate a new certificate authority (CA) for a Claude Enterprise MCP tunnel that already lists one. The rule for reusing it depends on which certificate option the Docker Compose deployment follows.

With "Your own CA", reuse a CA already created for that option if it is active on the tunnel and setup hasn't refused it, as when several clusters share it. Take its `ca.crt` and `ca.key`, and skip both creating a CA and adding it to the tunnel.

With "Your own server certificate", reuse a CA already created for that option if it is active on the tunnel. Take its `ca.crt` and skip the same two steps, because a new CA takes one of the tunnel's two places. Issuing and checking the server certificate still has to happen.